During a cleanup, the developer of a knitting-pattern explainer removes the server route that relayed questions to Claude and lets the web page call the Claude API itself. Requests immediately come back as 401 errors whose message begins `CORS requests are not allowed for this Organization`.

Two conditions together produce that response. First, the request carries an `Origin` header, which browsers add. Second, a setting on the organization or workspace blocks requests sent directly from a browser. Removing the relay made the browser the sender, which met the first condition, and the existing setting supplied the second.

Although the status is 401, the credential is not at fault, so replacing the key won't help. Changing the browser request won't either. The developer restores the relay so that the call to the Claude API leaves from the product's own back end.